**Worked example: repairing a result claim in an outreach email**

The outreach-composer skill, part of Anthropic's small-business plugin in the GitHub repository anthropics/knowledge-work-plugins, comes with a gotchas file, a list of failure modes that make an owner stop using the skill after one bad draft. One entry is called "an invented result". The sample text below shows the mistake and its repair.

Here is the draft sentence that the file marks as bad:

```
We've helped dozens of property managers reduce HVAC spend by up to 30%.
```

The sentence reads smoothly, but the file asks where the 30% came from and answers "Nowhere." An email like this is sent under the business owner's own name, so a prospect who books a call can ask about the figure, and the owner is the one who has to back it up. When the number is untrue, the skill treats that as a real problem and not a matter of style.

The good version drops the vague crowd of clients and names a single sample customer with a concrete before and after:

```
Corwin & Bay went from 9 separate contracts to 1 last year, came out 14%
cheaper.
```

Claude's instruction is to take any such figure from actual customer data. When the data holds no number, the claim is left out. An owner may have no comparable result at all, and in that case the email describes what the owner does rather than manufacturing evidence to fill the gap.